The MVP (minimum viable product) stage follows the Idea stage in Anthropic's Founder's Playbook. At this transition the founder's guiding question goes from "Is this worth building?" to "What exactly should we build first?" The guide says AI's primary role changes at the same point, shifting from research partner to construction crew. It describes a founder who has finished the Idea stage as executing against evidence instead of betting on a hunch.